**The survey says hundreds, the report says dozens**

A sports league's IT developer is deciding which app integrations to keep funding. Staff surveys show wide use of the scheduling connector from Cowork, yet the number of different people reported for it stays low, whichever month he picks.

Certain Claude Enterprise Analytics API numbers can be low on any date for restricted organizations. They are `distinct_connectors_used_count` in user activity (in `cowork_metrics` and `chat_cowork_unified_metrics.sessions`), and `distinct_user_count` and `unclassified_call_count` for each connector in connector usage. The undercount can occur when an organization uses customer-managed encryption keys, and also under some other data-handling restrictions.

Not using those keys therefore does not rule it out. The developer should ask the league's Anthropic account team whether a restriction applies. If one does, these three numbers may understate real use and make a weak basis for cutting a connector.